The consequential-action gate in the hiring-review skill of Anthropic's employment-legal plugin (anthropics/claude-for-legal) applies when the user's configured role is Non-lawyer. Before producing a "Clear to send" recommendation or a final offer letter for signature, Claude is told to ask whether an attorney has reviewed the offer, and not to produce "Clear to send" without an explicit yes. A marked draft flagged for attorney review is fine. The skill's stated reason is that the letter is a contract, and restrictive covenants, classification and jurisdiction-specific terms are difficult to reset once sent.